**Claude vision as a fake-image detector: not reliable**

Claude vision should not serve as a detector of fake or synthetic pictures. Claude models such as Claude Opus 5.6 are unable to determine whether an image was generated by AI. If a prompt asks the question anyway, the reply might be wrong, so a verdict of "authentic" or "generated" from Claude is not a basis for any decision.